Planning to allow only listed hosts from day one? If the sandboxes of self-hosted Claude Managed Agents aren't yet installed on your Kubernetes cluster, run the egress gateway's steps with `install` in place of `upgrade` in the final `helm` command. Deciding early matters, because a later move into or out of `gateway` or `closed` leaves existing sandboxes unable to work, and their `/workspace` files are deleted on replacement. Pick the value of `egress.mode` in `cma-values.yaml` before any real session runs.